A game designer has just worked through a tricky level-balance problem in a conversation with Claude and ended up with three new tasks for her team. Her question is whether those tasks have to be copied out of the chat and entered somewhere else before her colleagues can see them.

If her team keeps its work in Tana, they do not. With Tana connected to Claude, a user can write new items back to the team's Tana knowledge graph, which is Tana's connected store of the team's knowledge, without leaving Claude. The listing's tool list includes createItems. Tana's listing in the Claude marketplace says that everything stays connected, searchable, and ready for the next conversation, "whether human or AI." So, by Tana's account, the designer's new items would be there for a teammate's later discussion or for a later AI conversation.